**Features of the UI State and Components System**

The UI State and Components System in the email agent demo (anthropics/claude-agent-sdk-demos) offers seven features. State is persistent, so data survives across sessions. Changes propagate in real time via WebSocket. TypeScript support with generics makes it type safe. Hot reload means templates reload automatically when their files change. An audit trail logs all state changes to JSONL. Components are interactive and can trigger actions from the UI. Finally, state stays independent of its presentation.